`if (!event.processed_at) continue` is the first line inside the history loop of a Claude Managed Agents reconnect. `processed_at` is the timestamp set when an event finishes processing, so a history entry lacking it is still queued. The line passes over such an entry before its ID reaches the seen set, leaving the live stream to deliver it once it is processed. In TypeScript, with `seenEventIds` as the set of handled IDs and `handle()` as your handler:

```ts
for await (const event of client.beta.sessions.events.list(session.id)) {
  if (!event.processed_at) continue
  seenEventIds.add(event.id)
  handle(event)
}
```